**I'm building a compatibility matrix for our multi-cloud setup. How many different rows does the Claude memory tool need?**

A single row is enough, since support doesn't vary by platform. The entry reads: Messages API, Available, all models. It covers the Claude API; Amazon Bedrock, Amazon Bedrock (bedrock-runtime) and Claude Platform on AWS; Claude Models on Google Cloud in both its Anthropic managed and Google managed forms; and Microsoft Foundry. None of the seven has a narrower model list or a different status for the memory tool, which is the client-side tool that lets Claude create, read, update and delete files that persist between sessions.